Claude in PowerPoint had narrower availability than Anthropic's other finance-related offerings as of February 5, 2026. It was a research preview open only to users on a Max, Team, or Enterprise plan. Claude Opus 4.6, Cowork, and Claude in Excel, by contrast, were available on all paid Claude plans on that date.